The major version number of the Anthropic Go SDK determines which Claude API version your requests use. The rule depends on timing: whichever API version was current on the release of that major version is the one the SDK's requests run under. For major version 2, which began with release 2.0.0, that is `2026-10-21`. An API version is something every Claude API request has.